# From startup to shutdown: the settings one self-hosted Claude Managed Agents server meets

Follow a single server process of self-hosted Claude Managed Agents (access is requested through your Anthropic account team) through its life. In this timeline, the server uses the `memory` data store.

**Starting.** No value was given for `server.api_key` (`CMA_SERVER__API_KEY`), the server API key. On the `memory` store that is allowed: the server creates a key itself, writes it to a file, and puts the path of that file in its log.

**Listening.** The process binds to the address in `server.addr`, which is `127.0.0.1:8400` when unset. Because `server.max_connections` is `0` by default, there is no cap on open connections. If you give it a cap, event streams, worker polls, and health probes all use up slots, and an extra connection waits until a slot frees or its client quits trying. On Kubernetes, probes that wait too long lead the kubelet to restart the pod.

**Creating resources.** A new session gets an ID such as `sesn_local_01…`. The word `local` comes from `server.id_marker`. With the value `none`, the ID would read `sesn_01…`, matching the hosted service.

**Checking health.** Once every `health.check_interval` (`60s` unless changed, and never less than `5s`), the server tests its credential for the inference provider, which is where it sends model calls. While the provider rejects that credential, the readiness probe returns `503`. Setting `health.upstream_affects_readiness` to `false` removes that link.

**Stopping.** A stop signal arrives. The default `server.shutdown_delay` of `0s` gives no extra serving time. A longer value, at most `5m`, keeps the server answering requests for that period while the readiness probe reports `not_ready`.